# Reference Card: Mid-Conversation Tool Changes (Beta) for Claude

**Purpose.** An application adds or removes tools between turns while the cached prompt prefix survives.

**Mechanism.** `tools[]` is not edited. The application appends a system-role message to `messages[]`, and that message holds a `tool_addition` or `tool_removal` block.

**Headers.** "By reference" names a tool already declared in `tools[]`. "By value" puts the full definition inside the `tool_addition`.

| Beta header | How an added tool is given | Platform note |
|---|---|---|
| `inline-tools-2026-09-15` | By reference or by value | Claude API, Claude Platform on AWS, Claude Models on Google Cloud (Anthropic managed), Microsoft Foundry |
| `mid-conversation-tool-changes-2026-07-01` | By reference only | The only header on Bedrock Mantle and Vertex |

**Models.**

| Family | Supported |
|---|---|
| Claude Opus | 4.8, 5, 5.5, 5.6 |
| Claude Fable | 5, 5.1, 5.2 |
| Claude Mythos | 5, 5.1, 5.2 |
| Claude Sonnet | 5.5, 5.6 (not Claude Sonnet 5) |
| Claude Haiku | 5.5 |

**Shapes (Python).** Both block types use the same `tool_reference` object in their `tool` field:

```python
{"role": "system", "content": [
    {"type": "tool_removal", "tool": {"type": "tool_reference", "name": "get_weather"}},
]}

{"role": "system", "content": [
    {"type": "tool_addition", "tool": {"type": "tool_reference", "name": "get_forecast"}},
]}
```

**Rules.**

- A removal message goes last in `messages` or immediately before an assistant message.
- A referenced addition needs a matching declaration in `tools[]`, with `"defer_loading": True` if the tool starts hidden.
- During the beta, the computer use and browser use tools cannot be given by value, so declare them in `tools` and add them by reference.
- Earlier previews had another header and other block shapes, and both are deprecated.
- The SDKs type these blocks on `client.beta.messages`.